Tired of switching to Xcode to press Run after every edit, Marco wants Claude to compile and launch his habit-tracking app again. Claude's iOS Simulator tools in Claude Code Desktop (public beta, macOS) refuse to build and run while Bash sandboxing and strict sandbox mode are both on, so the fix is turning strict sandbox mode off.

It takes two steps. First, in the desktop app he opens **Settings > Code** or **Settings > Claude Code**, whichever his app shows, and turns off the **Strict sandbox mode** toggle, which changes his user settings across all projects. Second, he checks his user, project, and local settings files and removes this entry from the `sandbox` object in any file that still sets it:

```json
"allowUnsandboxedCommands": false
```

Marco is accepting a side effect: with strict sandbox mode off, Claude can also retry shell commands outside the sandbox.